Field technicians using a repair-manual chat app want a "short answers" button for small screens. The manual sits in a large cached system prompt, and the developer doesn't want the button to disturb it, since any change to a cached prefix invalidates what follows.

A mid-conversation system message, an operator instruction placed inside the Claude API's `messages` list, does this in the Anthropic Python SDK without a beta header:

```python
import anthropic

client = anthropic.Anthropic()
response = client.messages.create(
    model=MODEL_ID,
    max_tokens=16000,
    system=[{"type": "text", "text": STABLE_SYSTEM, "cache_control": {"type": "ephemeral"}}],
    messages=history + [
        {"role": "user", "content": user_message},
        {"role": "system", "content": "Terse mode enabled - keep responses under 40 words."},
    ],
)
```

`STABLE_SYSTEM` holds the manual and stays unchanged, `history` lists earlier turns, and `user_message` is the new question. The instruction follows the user message and ends the list, which is a valid position. `MODEL_ID` must support the feature; otherwise the API returns a 400.